A newly hired compliance analyst is handed the team's regulatory roundup and asks how to read it. The reg-feed-watcher skill, from the regulatory-legal plugin in Anthropic's claude-for-legal repository, builds it from a template titled "Regulatory Feed Check — [date]".

The top lists the period covered, the feeds checked and the total items found. A Bottom line follows, giving the gaps that need action by a date and the top 3. Three tiers come next. Under 🔴 Always material, each item carries a recommendation to run policy-diff against the likely affected policy. 🟡 Review-worthy items show any deadline. 📝 FYI holds a count with titles and links only.

Below the tiers are the updated last-check timestamp and the number of proposed rules (NPRMs) with open comment decisions. To review those, the analyst runs `/regulatory-legal:comments`.